`type` and `skill_id` are the two fields that describe each Agent Skill in a Claude Messages API request. Agent Skills are packages of instructions and resources that extend Claude, and every Skill the request uses gets an entry with these fields in `container.skills`. The request must also include the code execution tool, since the Skills run inside that tool's container.